**Mixing beta and non-beta Claude API types in one C# file**

Sometimes a single file calls both `client.Messages.*` and `client.Beta.Messages.*`. Importing both type namespaces of the Anthropic C# SDK directly makes shared unprefixed names ambiguous (error CS0104). The way around it is to leave the short names to the beta namespace and put the non-beta namespace behind an alias. The request type for a beta call is then written `MessageCreateParams`, while the one for a non-beta call is qualified as `NonBeta.MessageCreateParams`.

```csharp
using Anthropic.Models.Beta.Messages;
using NonBeta = Anthropic.Models.Messages;

var plain = new NonBeta.MessageCreateParams
{
    Model = "claude-opus-5-6",
    MaxTokens = 16000,
    Messages = [new NonBeta.UserMessageParam { Content = "Hello" }],
};
```